After a deal closes, a 100-day plan and an EBITDA bridge can be drafted in Claude for Financial Services with `/value-creation`, the command for the value-creation-plan skill. Tracking a portfolio company's KPIs and variances uses `/portfolio`, which runs portfolio-monitoring. Assessing how ready a portfolio company is for AI is done with `/ai-readiness`, named after the ai-readiness skill. The three sit in the private-equity vertical plugin of Anthropic's anthropics/financial-services repository.